All tests pass and nothing raises, yet the outgoing request log of a Ruby crowdfunding site shows that its Claude model lookups have lost their `anthropic-beta` header. The code still passes `betas:` to `client.models.list`.

This happens in the Ruby SDK for Claude API version `2026-10-21`. Neither `client.models.retrieve` nor `client.models.list` takes `betas:` any longer. Passing it does not raise an error, but it no longer sets the `anthropic-beta` header, so the mistake is silent. Beta headers go out only through the same methods on `client.beta.models`:

```ruby
# Before
page = client.models.list(betas: [beta])

# After
page = client.beta.models.list(betas: [beta])
```

Since no exception points to the stale calls, search the code for `client.models` used with `betas:`. The beta methods return `Anthropic::Beta::BetaModelInfo` rather than `Anthropic::ModelInfo`.